**Q: If our HR system is hooked up, I'm guessing the `/performance-review` command can bring in past reviews so I don't have to paste them. Is that so?**

A: Yes, provided that an HRIS connector, meaning a connection to your HR system, is in place. The `performance-review` skill in the human-resources plugin of Anthropic's anthropics/knowledge-work-plugins repository refers to that connector with the placeholder `~~HRIS`. When it is connected, the skill tells Claude to do two things: pull prior review history and goal tracking data, and pre-populate employee details and current role information. The connector is optional. According to the plugin's README, all of its commands also work standalone, in which case you provide the context and details yourself.